Canva began formalizing and expanding its AI assistant tooling in mid-2024. According to Anthropic's customer story about the company, it followed a top-down philosophy driven by its founders, which aimed to empower the workforce through familiarity with the technology. Samantha Garrett, who heads Canva's internal AI Solutions team within the IT Department, explained: "We knew it was up to us to give our team the space and time to test, learn and discover what good prompting looks like."